**Splitting a monthly Claude Tag audit between a script and a person**

Teams that review their Slack configuration on a schedule usually want to automate the whole job. The Claude Tag API (beta, for Claude Enterprise organizations only) covers much of it with an Enterprise Admin API key that has the `read:claude_tag` scope, but some checks still need someone signed in to claude.ai. The table assigns each item. A Bundle is a named set of access, such as connectors and repositories, and its targets are its attachments to channels and workspaces.

| Item to review | What the script gets from the API | What remains |
|---|---|---|
| Bundle attached to a channel or workspace | Appears in the Bundle's target list | Match the `slch_` or `slws_` ID |
| Bundle attached to the Slack defaults (organization-wide values set in claude.ai) | Not a target | Check claude.ai |
| Bundle attached through a rule that covers many channels | Not a target | Check claude.ai |
| Enterprise Grid workspace that isn't set up | Missing from List Slack Workspaces | Check claude.ai |
| Bundle that Claude Tag manages, such as one it creates for a channel | Missing from List Bundles | Treat the API's Bundle list as partial |

Two scheduling consequences follow. First, the claude.ai review belongs in every run, because attachments other than channels and workspaces never show up as targets, however often the script polls. Second, an organization with a Slack Enterprise Grid can't take the API's workspace list as its roster of Grid workspaces. The person doing the manual half looks in claude.ai for the ones that aren't set up.

In the report, label the Bundle count as "Bundles returned by the API", since managed Bundles aren't in it.